**Looking up events and tickets from Claude**

Someone who wants to search for live events and view tickets through Claude can look in the Claude marketplace on claude.com. The plugin that covers this is Ticketmaster, which the marketplace introduces with the line "Search Ticketmaster For Events And View Tickets". Adding it starts from the plugin's own marketplace page, where the button reads "Add to Claude".